No slash command or special invocation is needed to start one interactive learning mode in Claude Code. After installation it switches on by itself when a session begins, the developer carries on with ordinary coding tasks, and Claude stops at strategic points to ask for input. The plugin that works this way is Learning Output Style.